The `add` method on `client.beta.sessions.resources` works on a Claude Managed Agents session that is already open. In the Ruby SDK it receives the session ID as its positional argument, followed by `type: "file"` and the `file_id:` of an uploaded file. What comes back is a session resource object with an ID of its own, prefixed `sesrsc_`.

```ruby
resource = client.beta.sessions.resources.add(
  session.id,
  type: "file",
  file_id: file.id
)
puts resource.id # "sesrsc_01ABC..."
```